A code review on a PHP insurance-claims intake tool has stalled. One pull request constructs an object for base64 image data in a single static call, another creates an empty object and chains a setter onto it, and the reviewer wants one house style.

Both forms are valid in the Anthropic PHP SDK, where typed objects such as `Base64ImageSource` are called value objects. The recommended style is the static `with` constructor, which receives the fields as named parameters. The builder form is provided as an alternative:

```php
// Recommended: static constructor ("..." stands for the remaining named arguments)
Base64ImageSource::with(data: 'U3RhaW5sZXNzIHJvY2tz', ...)

// Alternative: builder
(new Base64ImageSource())->withData('U3RhaW5sZXNzIHJvY2tz')
```

A team that wants to follow the SDK's recommendation standardizes on `::with(...)`, and the builder version needs no fix for correctness.